**`FORCE_AUTOUPDATE_PLUGINS`, `agent_type` and zod in Claude Code 2.1.2**

`FORCE_AUTOUPDATE_PLUGINS` is an environment variable added in Claude Code 2.1.2 that allows plugin autoupdate even when the main auto-updater is disabled. `agent_type`, from the same release, was added to the input of SessionStart hooks and is populated if `--agent` is specified. Version 2.1.2 also changed the SDK's minimum zod peer dependency to ^4.0.0.